A product legal team that has just installed the `product-legal` plugin, that is onboarding product counsel, or whose plugin config still contains placeholders needs the plugin to learn how much risk the company tolerates at launch. The plugin gets that calibration by linking to the launch tracker and reading earlier launch reviews. In Anthropic's anthropics/claude-for-legal repository on GitHub, the skill that handles this setup is called `cold-start-interview`.